Building on Managed Agents means going without the SDK's automatic retry of refusals on other models; the refused turn has to be handled another way. That retry capability exists solely for the Claude Messages API, where it is a beta feature limited to select models. Its name is client-side fallback, and it ships as middleware that you set on the SDK client.